**Staying informed about Anthropic's operating locations**

The places where Anthropic operates matter for commercial customers because Anthropic may process data for internal processes, such as product support, in countries where it or its affiliates operate. Several cloud service providers, recorded in the Subprocessor list, also process customer data. A Claude Enterprise or Anthropic API customer who wants to be told proactively where Anthropic or its Subprocessors operate should subscribe to Anthropic's Trust Center News Feed.